**Q: I heard an Anthropic rep let Claude Cowork write to Salesforce unchecked from day one. Is that what happened?**

No, he started with a validation step on every update. Anthropic's guide "How teams at Anthropic use Claude Cowork" says he removed it only after enough manual checks confirmed Claude was getting it right.

The skill he built auto-updates Salesforce opportunities after calls. Claude takes the call context, fills in every required field, and writes the description, use cases, notes and next steps in his preferred format. The guide, which describes five levels of adoption, calls this progression of running a skill supervised and then scheduled the Level 2 to Level 3 move. It says the move saves hours per week.